To put one skill, such as an incident postmortem template, in front of every member of a Claude Enterprise organization already switched on, an Owner uploads it. Members who don't want it can turn it off for their own use, but they can't add or remove such skills unless they are an Owner or hold a role with Libraries set to "Can manage". This way of distributing a skill is called Owner provisioning.